A university IT administrator, Kwame, wants a "department" label to offer a new choice, but he half remembers a colleague adding and later retiring the same choice last year.

In the Claude beta API the label is a project tag key, and each key has a list of values. He reads that list, which is sorted by each value's lower-case form, and adds to it on the same path:

```
GET  /v1/organizations/apps/project_tag_keys/{project_tag_key_id}/values
POST /v1/organizations/apps/project_tag_keys/{project_tag_key_id}/values
```

Adding a value that is already on the list returns it unchanged. That includes archived values: adding one again does not revive it, and it stays archived. So after the `POST`, Kwame checks `archived_at` in the response to learn whether he got back his colleague's retired value.